A graduate student starting a new project faces three very different jobs at once: reading what has already been published, crunching her data, and writing the bench procedure for her next experiment. She wonders whether one tool could take on all three.

Biomni is built for that spread of work. It is an AI agent, meaning a system that plans and carries out tasks, created by Stanford researchers on the Claude Platform. Researchers use it to automate complex biomedical workflows, from literature reviews to bioinformatics analysis to wet-lab experimental protocol design. Anthropic's customer case study on Biomni says this expands research capabilities while maintaining expert-level accuracy. The same case study lists Biomni as a small organization in North America, filed under life sciences and beneficial deployments.